# Worked example: four workloads that each want a fixed thinking budget

Extended thinking lets a Messages API request give Claude a token budget for reasoning before it answers, using `thinking.type: "enabled"` with `budget_tokens`. It is a legacy feature that only select models support. Each supported pairing of model and platform is marked either available or deprecated, so a check needs both the model and the platform. Consider a team with four workloads that all set a budget.

**Workload 1: Claude Opus 4.5 on the Claude API.** This pairing is available. On the Claude API's Messages API, extended thinking is available for three models: Claude Mythos Preview, Claude Opus 4.5 and Claude Haiku 4.5.

**Workload 2: Claude Mythos Preview, moving from the Claude API to Claude Platform on AWS.** The starting point is available, but the destination isn't listed. Extended thinking for Claude Mythos Preview appears only on the Claude API, and not on Amazon Bedrock, Claude Platform on AWS, Google Cloud or Microsoft Foundry.

**Workload 3: Claude Opus 4.5 on Microsoft Foundry hosted on Azure.** This pairing isn't listed either. Microsoft Foundry hosted on Azure lists extended thinking for Claude Haiku 4.5 alone, and so does Amazon Bedrock, which is distinct from Amazon Bedrock (bedrock-runtime).

**Workload 4: Claude Haiku 4.5 on Amazon Bedrock.** This pairing is available, since Claude Haiku 4.5 is the single model listed there.

Workloads 1 and 4 can proceed as planned, while workloads 2 and 3 need a different model or platform to stay on a listed pairing. Upgrading to Claude 4.7 or a later model wouldn't preserve the budget, because those models reject extended thinking requests with a 400 error. The recommended alternative is adaptive thinking, where effort controls depth and cost.